**Q: How does my MCP server tell Claude that it handles files? I assume I list both `upload` and `download` somewhere.**

List the extension, but leave out `download`, which is a client setting. In your response to `server/discover`, put the experimental extension `io.modelcontextprotocol/files` under `capabilities.extensions`. A Claude connector that takes uploads sets it to `{ "upload": {} }`, as in this example, which omits the response's other members:

```json
{
  "supportedVersions": ["2026-07-28"],
  "capabilities": {
    "extensions": {
      "io.modelcontextprotocol/files": { "upload": {} }
    }
  }
}
```

A server that only returns files sets the value to `{}`. File transfers need MCP revision 2026-07-28 over Streamable HTTP, served along with the revisions that you serve today. Expect breaking changes to the extension.